**What's the basic pitch for AI agents in Anthropic's "Building Effective AI Agents" guide? How are they supposed to differ from regular generative AI?**

The guide's executive summary opens with a two-sentence contrast: "Generative AI answers questions. AI agents solve problems." Anthropic's argument is that agents give companies across industries the potential to scale operations in ways that current automation could never deliver. It names three such areas. The first is open-ended problem-solving, the second is dynamic decision-making, and the third is complex multistep processes where the path forward isn't predetermined. An AI agent, in the guide's sense, is a system built on a large language model that directs its own process and tool use.